**If I follow up on an old Anthropic support chat, do I have to explain everything again?**

*I'm new to this. I sent a long message to Claude support with screenshots, and I haven't heard back. If I write again, does the thread restart? And do I need the chat window, or can I just answer by email?*

Nothing gets lost, and either channel works. When you reply in your existing Anthropic support conversation, it moves back into the queue with its history intact, so what you sent earlier stays attached. You can send that follow-up from the support messenger (the chat you open through "Get help") or by email. Chat and email are the same conversation, so a reply to an email from that thread continues the conversation you started.